Significant changes should get a security check before they are committed, and every repository holding production code should have its pull requests reviewed automatically. In Claude Code, the first need is met by running `/security-review` and the second by configuring the security review GitHub action. For optimal results, a team can also consider tuning the filtering rules to its own security requirements and codebase characteristics. Manual code reviews and existing security practices stay in place alongside these tools.